A single number of seconds cannot express different limits for connecting, writing and reading. When a Claude API client in Python needs that finer control, such as `connect=2.0`, `write=10.0` and `read=5.0`, the Anthropic Python SDK accepts an object holding those values in the client's `timeout` argument. The class used to build that object is `anthropic.Timeout`.

```python
import anthropic

timeout = anthropic.Timeout(60.0, read=5.0, write=10.0, connect=2.0)
client = anthropic.Anthropic(timeout=timeout)
```